An IT director has been polling team leads by email to guess whether spending comes from coding, chat, the browser or Slack. Grouping the legacy Claude Enterprise cost report, `GET /v1/organizations/analytics/cost_report`, with `group_by[]=product` answers this directly. It requires a Claude Enterprise plan and an API key with the `read:analytics` scope.

Values of `product` include `chat`, `claude_code`, `cowork`, `office_agent`, `claude_in_chrome`, `claude_design`, `claude-tag`, `chat_cowork_unified`, `claude_meetings` and `science`. The hyphenated `claude-tag` is Claude Tag, the Claude product in Slack. A row labelled `cc_security_autopatch` is work that Claude Security runs for the organization. Some unattributed usage is reported as "other".

The field is null when product is not in `group_by[]`, and it can also be null on grouped rows whose usage cannot be attributed to a known surface. New integrations should use `GET /v1/organizations/analytics/cost`.